Anthropic's Enterprise AI Transformation Guide for Life Sciences lays out a 90-day pilot roadmap divided into three phases. Days 1–30 are called "Start and scaffold," Days 31–60 are "Prove," and Days 61–90 are "Scale." The guide holds that ninety days gives enough time to lay the foundation, prove value with real users and earn the mandate to scale, without compromising the rigor that regulated science demands.